**Without a developer role I can still read agents in Terraform. Do skills and memory follow the same rule?**

Neither does. On the Claude API, a login used with the Anthropic Terraform provider acts with your role, and these Claude Managed Agents resources sit at opposite ends:

- Memory stores and memories (the beta types `anthropic_beta_memory_store` and `anthropic_beta_memory`) require no developer role.
- Skills (`anthropic_skill`) require a developer role or higher, and that includes merely reading them.

Switching to a personal key scoped to a workspace doesn't sidestep roles. Your role limits that key as well, and the limits extend to skills and to reading environments.